# Which Get Agent Request Fits Your Platform?

The beta Get Agent endpoint for Managed Agents (`GET /v1/agents/{agent_id}`) has a different base URL and authentication method on each of three platforms. Two headers stay the same in the example calls for all three: `anthropic-version: 2026-10-21` and `anthropic-beta: managed-agents-2026-04-01`.

| Platform | Host | Authentication | Workspace ID in the example call |
|---|---|---|---|
| Claude API | `api.anthropic.com` | Bearer token with the API key | Not sent |
| Claude Platform on AWS | `aws-external-anthropic.$AWS_REGION.api.aws` | SigV4 (AWS request signing) | `anthropic-workspace-id` header |
| Google Cloud (Anthropic managed) | `claude.googleapis.com` | Bearer token from `gcloud` | URL path |

**If you use the Claude API with an API key:**

```bash
curl https://api.anthropic.com/v1/agents/$AGENT_ID \
    -H 'anthropic-version: 2026-10-21' \
    -H 'anthropic-beta: managed-agents-2026-04-01' \
    -H "Authorization: Bearer $ANTHROPIC_API_KEY"
```

**If you use Claude Platform on AWS,** call `https://aws-external-anthropic.$AWS_REGION.api.aws/v1/agents/$AGENT_ID` and sign the request with `--aws-sigv4 "aws:amz:$AWS_REGION:aws-external-anthropic"` and `--user "$AWS_ACCESS_KEY_ID:$AWS_SECRET_ACCESS_KEY"`. Add the headers `x-amz-security-token: $AWS_SESSION_TOKEN` and `anthropic-workspace-id: $ANTHROPIC_AWS_WORKSPACE_ID`.

**If you use Google Cloud (Anthropic managed),** the project and the workspace both belong in the path: `https://claude.googleapis.com/v1/projects/$ANTHROPIC_GOOGLE_CLOUD_PROJECT/locations/global/workspaces/$ANTHROPIC_GOOGLE_CLOUD_WORKSPACE_ID/invoke/v1/agents/$AGENT_ID`. Authenticate with `Authorization: Bearer $(gcloud auth application-default print-access-token)`.

The endpoint itself lists three headers, each marked optional: `anthropic-version` (a string), `anthropic-beta` (an array of AnthropicBeta values) and `anthropic-workspace-id` (a string). Of the three example calls, only the AWS one sends `anthropic-workspace-id`.